**Reviewing a teammate's local MCP tunnel setup. Are the images on `latest`, and do the services come back if they exit?**

If your teammate followed the Docker Compose quickstart for MCP tunnels on Claude Platform (research preview), no image uses `latest`. The `docker-compose.yaml` declares three services:

- `mcp-proxy`, the tunnel's proxy, with its image pinned by sha256 digest
- `cloudflared`, the other half of the two-container tunnel stack, also pinned by sha256 digest
- `hello-mcp`, the sample MCP server, which uses the tag `python:3.13-slim`

All three carry the same restart policy:

```yaml
restart: unless-stopped
```

This file is meant for local testing with manually provisioned credentials. Production has separate paths: Deploy with Docker Compose and Deploy with Helm.